A physiotherapist launching a company alone has limited hours and wants to know where AI would make the biggest difference, so that she does not scatter her effort. Anthropic's "The founder's playbook: Building an AI-native startup" names three areas in particular where AI helps a startup function like a much larger organization. The first is research, which the playbook likens to an on-call expert for every domain. The second is agentic coding, in which a founder describes what to build in plain language and directs AI to produce the codebase. The third is automating workflows for key business operations, so that recurring tasks such as weekly reports happen automatically. Research, agentic coding and workflow automation give the physiotherapist three places to start, according to Anthropic.